**Worked example: a Claude Code 2.1.75 session over SSH**

A developer connects to a remote machine over SSH and runs Claude Code 2.1.75 to fix an authentication bug.

She first labels the session. After she uses `/rename`, the session name shows on the prompt bar, a display added in 2.1.75. She also runs `/color`, which that release made available to all users, to set a prompt-bar color for this session.

To begin the task she types one line:

```
/plan fix the auth bug
```

The optional description argument dates from 2.1.72. With it, Claude Code enters plan mode and starts immediately.

While Claude is responding, she decides to change the effort level. The `/effort` command has worked mid-response since 2.1.73, matching the behavior of `/model`. Version 2.1.72 had simplified the levels to low, medium and high, removed max, and introduced the symbols ○ ◐ ●. A brief notification appears in place of the persistent icon used earlier. When she wants the default back, she runs:

```
/effort auto
```

She then wants part of Claude's answer saved on disk. Inside `/copy` she presses `w`, a key added in 2.1.72 that writes the focused selection directly to a file. It bypasses the clipboard, which is useful over SSH.

Back on her own machine she uses voice input, whose activation key defaults to space. Version 2.1.71 added the `voice:pushToTalk` keybinding, so she rebinds it in `keybindings.json` to `meta+k`. Modifier+letter combinations of that kind have zero typing interference.